The Team Chat App Card Builder, at https://appssdk.zoom.us/cardbuilder/, is the tool that the Zoom plugin's message card reference names for testing cards sent by Zoom Team Chat chatbots. Cards are the rich interactive messages assembled from components such as text, buttons and fields. The reference lists three uses for the builder: previewing card designs, testing layouts and generating JSON.